Priya builds an internal assistant for a plumbing supply company. Staff often ask about a particular product sheet, and in her current setup Claude must call a lookup tool every time it needs to read one. She would rather put the sheet in front of Claude along with the question.

Resources in the Model Context Protocol (MCP) fit this need. A resource is data that an MCP server exposes so that an application can include it directly in a prompt to a model like Claude, rather than requiring tool calls to reach it. Priya defines the product sheets as resources on her MCP server. Her application then uses its MCP client to request a sheet by its URI and places the returned contents in the prompt it sends to Claude.